**`system`, `tools` and what a Claude gateway must not touch**

The top-level `system` field and the `tools` array are two places where a library or gateway can break the Claude API's preserved `thinking` blocks. Moving a caller's `role: "system"` message into `system` invalidates every thinking block in the conversation, so the message stays where the caller put it. `tools` should never be removed to switch tool use off. Send this instead:

```json
"tool_choice": {"type": "none"}
```